Inner TLS protects payloads in an MCP tunnel on Claude Platform (research preview). It is a second TLS handshake that travels inside the tunnel's plaintext WebSocket stream and joins Anthropic's back end to your proxy, the routing container in your network. During the handshake the proxy presents a server certificate signed by a CA (certificate authority) that you registered on the tunnel. You alone hold the private key, so the transport provider cannot read request or response payloads.